Partway through a conversation, a developer might need to connect another MCP server, alter a tool's permission policy, or narrow the sites that the web tools can reach. None of this requires starting over in the Claude Managed Agents beta. An idle session accepts new values for `agent.tools` and `agent.mcp_servers`, including web settings like `allowed_domains` and `blocked_domains`, and new domain lists hold for the remainder of that session. The method for it is `sessions.update()`, shown here in the Python SDK with `new_tools` as the whole tool list:

```python
client.beta.sessions.update(session.id, agent={"tools": new_tools})
```